Nadia manages promotion for a bicycle retailer and has asked Claude for a spring campaign plan. She suspects her budget may be cut, and she wonders whether she can keep working from the plan once it arrives.

She is using `/campaign-plan`, a command in Anthropic's marketing plugin (anthropics/knowledge-work-plugins), which is designed primarily for Cowork, Anthropic's agentic desktop application, and also works in Claude Code. The `campaign-plan` skill tells Claude to present the full campaign brief with clear headings and formatting, and then to ask:

"Would you like me to:
- Dive deeper into any section?
- Draft specific content pieces from the calendar?
- Create a competitive analysis to inform the messaging?
- Adjust the plan for a different budget or timeline?"

The last option fits Nadia's worry about a smaller budget. The second would turn calendar entries into drafts.